A fitness coaching app wants to update a member's account page whenever Anthropic restricts that member's user profile. The sample notice that the developer codes against has a few IDs and no details of the change.

With organization webhooks (beta on the Claude API), the details come from a follow-up request. Take `data.id` from the event, which is the profile's ID, and retrieve the profile:

```
GET /v1/user_profiles/{id}
```

The same call is available in the SDKs and the CLI:

- Python: `client.user_profiles.retrieve()`
- TypeScript: `client.userProfiles.retrieve()`
- Go: `client.UserProfiles.Get()`
- CLI: `ant user-profiles retrieve`

The profile's `enforcement_actions` and `enforcement_status` fields show its current state. A `404` means that the profile was deleted, so the handler needs a branch for that case. Delivery of user profile events isn't live and Anthropic doesn't send them, but the handler can be written now.